Debugging a slow Messages API request to Claude is easier with a trace, the step-by-step record of that request, and such traces follow the vendor-neutral OpenTelemetry standard. One platform where OpenTelemetry tracing covers the Messages API on every Claude model, without a listing for Managed Agents, is Microsoft Foundry. A developer planning observability there can count on Messages API tracing regardless of model.